**The working vocabulary of the Code Modernization plugin**

Anthropic's Code Modernization plugin for Claude Code names three kinds of move for a legacy system. An *uplift* takes the code to a newer version of the same technology. A *transform* rewrites it in another technology. A *reimagine* rebuilds it on a new architecture. An uplift is driven by the *delta catalog*, the list of things the newer version breaks that this particular code actually uses.

What the old system does is recorded in *business rule cards*. Each card describes one thing the system does in Given / When / Then form and cites the file and line it comes from, so a person can check it against the code. Rules carry a priority. A rule is *P0* when getting it wrong would defeat the system's purpose or would be costly or irreversible. All remaining rules are P1 or P2.

Between analysis and construction stands the *brief*, the written plan organized phase by phase. The user approves it, and commands never build anything before that approval, which makes `brief` a human approval gate. The *pilot* is the first small unit built end to end. Its purpose is to get lessons written down before the rest of the system is attempted.

One more term concerns the tests. A *canary* is a one-line break placed in the new code on purpose. The tests must fail when it is present, and that failure proves the tests are capable of failing at all.